A firm that wants to run a finance agent programmatically can use a cookbook for Claude Managed Agents, while a team working in Claude Cowork or Claude Code can use a plugin on any paid plan. Anthropic supplies both options for all ten of its ready-to-run agent templates for financial services, which the Claude changelog introduced on May 5, 2026.